A wildlife photographer shares pictures of shorebirds on Bluesky and wants each image to come with a clear written description of what it shows. He would also like someone to check the wording that goes with his visuals before he shares them.

The skill for this job is `bluesky-accessible-media`, part of the Bluesky Posts Skills plugin that Automations.app offers in the Claude marketplace. It produces three things for organic Bluesky posts: human-readable media descriptions, alt text (the text alternative attached to an image), and visual-copy QA, a quality check of the copy tied to the visuals. After adding the plugin to Claude, the photographer can use this skill when he prepares a post about his latest sandpiper photos. The plugin is instruction-only and does not post, so he enters the finished text on Bluesky himself.